Montgomery County Food Bank, which supplies food across Montgomery County, Texas, cut its biweekly driver and warehouse associate overtime from 99 hours to 11, according to Anthropic's customer case study on the organization. Scott Burns, the food bank's President and CEO, credited the drop in large part to an analysis of work shifts that Claude supported. The case study describes fleet and operations costs as the clearest measure so far of Claude's effect at the food bank.